**Q: How do I run claude-md-improver?**

Ask for it in natural language. `claude-md-improver` is a skill in the CLAUDE.md Management Plugin, found at `plugins/claude-md-management` in Anthropic's `claude-plugins-official` repository, and the plugin's README gives two sample requests:

```
"audit my CLAUDE.md files"
"check if my CLAUDE.md is up to date"
```

A request like these has the skill audit your CLAUDE.md files against the current state of the codebase. In the README's example, the skill shows quality scores and recommended updates. This differs from the plugin's second tool, `/revise-claude-md`, which is a command that you type by name to capture learnings from the current session.